**A token that finishes the answer but credits nothing**

A greeting-card generator sends short, uncached prompts to claude-fable-5-1. One verse was refused halfway. The developer passed the refusal's token to a second model, which finished the verse, yet no credit appeared.

This is how fallback credit (beta `fallback-credit-2026-07-01` on the Claude API) works. A refusal can have a value in `stop_details.fallback_credit_token` for either of two reasons: the request read tokens from the cache, or it produced output that another model can continue. A token that comes from partial output alone lets the retry continue the response and credits nothing. The card request had no cache read, so continuing was the token's only use.

The developer should also inspect the retry's own `stop_details`. A retry that is refused too can return a new token, which the code can pick up for a further attempt.